**Deploying a website or web app to AWS from Claude**

Someone who wants to deploy and host a website or web app on AWS can find a plugin for that job on the Claude marketplace. The deployment and hosting it describes use AWS Amplify Gen 3, and projects that already exist on Amplify Gen 2 fall within its coverage too. The plugin is named AWS Amplify, and its marketplace page is claude.com/marketplace/plugins/aws-amplify.